**Hermoso plugin for Claude: page submission to Google, Bing and IndexNow, all three?**

Yes. The listing for Hermoso SEO & AI Search, a plugin in the Claude marketplace, says that it can "submit pages to Google, Bing and IndexNow." Those three are the submission destinations the listing names. Submission is described together with the plugin's other search tasks, which include auditing pages, researching keywords and publishing approved blog posts, and all of it serves the plugin's stated aim of getting a website found in search engines and named in AI answers.